**Using a client ID and secret that someone handed over**

The identity team gave Noor a client ID, a secret and a list of permissions to request for a protected MCP server. She wants the MCP Inspector to sign in with them, and she plans to share her server list with teammates afterwards.

Three OAuth fields in the server's Inspector catalog entry cover this. `oauth.clientId` is the OAuth client ID for a static client. `oauth.clientSecret` is the secret for a confidential client. `oauth.scopes` holds the scopes to request, given as one string rather than an array.

The client secret is kept in the Inspector's secret store, not in the catalog file. On most desktop installs that store is the OS keychain, while a host with no reachable keychain falls back to `secrets.json`, unencrypted unless a key is supplied. Sharing `mcp.json` therefore doesn't pass on Noor's secret.